**Error handling convention for email-agent demo actions: let exceptions bubble up, or catch them in the handler?**

Catch them. The example action handlers in the email-agent demo (anthropics/claude-agent-sdk-demos, TypeScript) put their work inside try/catch and do not rethrow. Progress goes to `context.log(message)`. In the catch block, they log again with `"error"` as the second argument and return an `ActionResult`, the handler's result object, with `success: false` and a message containing `error.message`. The CEO weekly summary handler has this shape:

```typescript
context.log(`Finding CEO weekly updates from the last ${weeksBack} weeks`);

try {
  // search, summarize, return a success result
} catch (error) {
  context.log(`Failed to summarize CEO updates: ${error}`, "error");
  return {
    success: false,
    message: `Failed to generate summary: ${error.message}`
  };
}
```

The urgent-support labeling handler does the same, returning "Failed to label urgent emails: " followed by the error's message.